Mei runs operations tooling for a game studio. Her script adds a new stored login for each service the team adopts, and after many successful runs the latest addition fails. She wonders whether her jobs that edit existing logins will start failing the same way.

The failed call returned HTTP 400 with the error code `credential_limit_exceeded`. In the Claude API beta reference, this means the Bundle, the object that holds the credentials, already holds as many credentials as it can. The reference also states: "Only a create returns this." Mei's update jobs will therefore never see this code. Only requests that create a credential can return it.

Her script can detect the condition by checking `error_code`. The accompanying `details` field is a `BetaCredentialLimitExceededErrorDetails` object containing `error_code: "credential_limit_exceeded"`.